Pulling the plug is the first instinct of a payroll startup's engineer when an alert suggests that a certificate's private key has leaked. Her finger is on the shutdown command for the stack behind the company's MCP tunnel in Claude Enterprise, and the Owner hasn't replied yet.

The compromise response sets a strict order: the Owner archives the tunnel, and only then does the stack stop. If the company's stack goes down first, an attacker's tunnel client could be the only one connected.

While she waits, she can save the logs, which takes 1 minute at most. Once the Owner confirms that **Archive** was selected under **Organization settings > Tunnels**, she runs the stop commands right away. Those commands cut open calls, so any call still in progress through the stack ends at that point.